Before deleting an old plugin, a Claude Enterprise administrator might want to know how often members use it and its skills. The Plugins API can list the plugin, show its version history, and delete it, but usage reporting is not one of its functions. Reports on plugin and skill usage come from the Analytics APIs.